The burst rule among Anthropic's sample Security posture detection rules alerts when one person makes more attestation changes in a short time than is usual for the organization. It runs in a SIEM (security information and event management) system over stored Compliance API Activity Feed activities, and the query is in no particular language:

```sql
type == "org_security_control_attestation_updated"
AND actor.type == "user_actor"
| group by organization_uuid, actor.user_id over a sliding 1 hour of created_at
| where count(distinct id) >= 10
```

The threshold of 10 and the 1-hour window are examples; choose both from your own activity.